**This Python call for a self-hosted Claude Managed Agents environment looks too short. Am I missing required fields?**

```python
client = anthropic.Anthropic()

environment = client.beta.environments.create(
    name="self-hosted", config={"type": "self_hosted"}
)
```

Nothing is missing. `{"type": "self_hosted"}` is the complete config for this environment type. It has no sub-fields for pools, capacity or networking, because those belong to infrastructure you operate: how many workers you run and what your containers can reach are decided on your side.

The call lives in the Python SDK's beta namespace and returns an environment with an `env_...` ID. From there, generate an environment key on the environment's Console page and start a worker so tool calls have somewhere to execute.